**Some plugins in our marketplace live in other places: one in a private GitHub repo, one on a non-GitHub host. What does the repository validator do with those?**

It handles them differently. Validate Plugin Marketplace Repository, the Plugins API endpoint at `POST /v1/organizations/plugin_marketplaces/validate_repository` for Claude Enterprise organizations, fetches plugin sources outside the marketplace from GitHub anonymously. With no sign-in behind the fetch, your private GitHub source is reported either as not found or as needing a GitHub sign-in.

The source on the other host isn't fetched at all during validation. The report notes that it will be checked when the marketplace actually synchronizes into claude.ai, so this validation hasn't examined that plugin's contents.